**Q: What kinds of projects does Anthropic's Code Modernization Playbook say Claude Code can be used for?**

A: The chapter "Real-world code modernization use cases" presents four use cases that, it says, teams can apply today with agentic coding tools like Claude Code: language migration, platform modernization, architecture transformation and integration modernization. The playbook's reason for doing this work is that code modernization removes the technical barriers that prevent organizations from implementing innovative customer experiences and operational improvements. Language migration covers moves such as C to Java. Platform modernization covers moves such as scheduled scripts to serverless functions, and architecture transformation covers splitting a monolithic application into microservices.